Automating payroll workflows and keeping watch on payment and compliance status are two things that a connector in Claude's marketplace claims to do, but only on a condition. The listing's wording is "With the required permissions, it can automate payroll workflows and monitor payment and compliance status." The connector making this claim is Zoho Payroll, listed as the Zoho Payroll MCP connector.